**I keep looking under workspaces in the Python SDK. Where's the method for declaring our S3 bucket?**

It sits under the beta organization namespace. For Enterprise Frontier Safeguards (EFS, in beta) customer-owned storage, this Admin API call in the Anthropic Python SDK registers an Amazon S3 bucket:

```python
import anthropic

client = anthropic.Anthropic()

storage = client.beta.organization.external_storage.create(
    display_name="Claude retention",
    provider_config={
        "type": "aws",
        "account_id": "111122223333",
        "bucket_name": "acme-claude-retention",
        "region": "us-east-1",
    },
)

print(f"id: {storage.id}")
print(f"status: {storage.status.type}")
```

The call creates an External Storage, Anthropic's record of your bucket, and `provider_config` identifies that bucket. Replace the account, name and region with your own. Before running it, set `ANTHROPIC_AUTH_TOKEN` to an `org:admin` access token from an account with the admin role, and unset `ANTHROPIC_API_KEY`. The two print lines show the record's ID and its status type.